The Eval table in the claude-api skill's full report viewer has a column for every declared metric, and each should hold a number whether the case passed or failed. Verification means clicking into one passing case and one failing case. A dash where a number belongs shows that the runner's `grade` output is not a `{metric_id: number}` dict. Correct the output and rebuild the report.